`list()` and `retrieve()` on `$client->beta->environments` read Managed Agents environments from PHP. An environment is the object a session refers to through `environmentID`. Called with no arguments, `list()` returns the environments, while `retrieve()` takes a single environment ID and fetches that one. Both methods are in the beta namespace of the Claude PHP SDK.

```php
$environments = $client->beta->environments->list();

$env = $client->beta->environments->retrieve($environment->id);
```